**Claude Tag: recap a channel over a time window**

A Claude Tag recap of a Slack channel can be limited to a time window by naming a starting point in the message. Post a prompt like this one in a channel Claude is in:

```text
@Claude catch me up on this channel since Monday.
```

The words "since Monday" set the boundary. Claude reads the channel history and returns a one-time summary covering that window, in a shape you can check.